Giving chosen groups a route to Anthropic's human support team on the Claude Enterprise plan starts with switching the feature on, continues with picking the existing groups whose members should get human help, and ends with saving. Before saving, the Primary Owner or Owner also decides whether Admins and Owners are covered, using the Always include Admins and Owners checkbox. All of this happens in organization settings, under the section called Support contacts.